The Android reference map is a short document in the virtual-agent skill of the Zoom plugin, a partner-built plugin in Anthropic's knowledge-work-plugins repository on GitHub. Among the patterns it records from the Zoom Virtual Agent Android samples, it observes that the Java and Kotlin implementations follow the same bridge contract. The bridge here is the link between JavaScript and the native Android layer, and the contract is the set of conventions by which the two sides communicate across it.